**The Convex Connector for Claude: An Overview**

The Claude marketplace on claude.com lists a connector called Convex. Its purpose is to link Claude to official Convex guidance for building full-stack JavaScript and TypeScript applications. The listing sums it up in one line: "Get Convex setup instructions, integration guidance, and scaling advice directly in Claude."

A connector gives Claude access to tools, and the Convex connector supplies four of them:

- `add_convex_to_existing_project`
- `get_convex_scaling_guidance`
- `get_runbook`
- `start_convex_app`

Three of these names point to a particular task: starting an app, adding Convex to a project that already exists, and getting advice on scaling. The fourth, `get_runbook`, reads the Convex runbook. It can return the complete setup guide, or it can return one specific section of that guide.

All four tools share the same limit. What comes back from them is instructions and reference material. They do not execute commands, and they do not modify projects. Customer databases are not inspected by these tools, and applications are not deployed through them. The Convex connector is therefore a channel for guidance. When `get_runbook` returns a setup guide, for instance, the tool has delivered text describing the steps, and carrying out those steps happens outside the connector's tools.